During review of a settings file, a colleague spots the proxy's key pasted in plain text. The file configures a self-hosted Claude Managed Agents server for a sports league's fixture-scheduling agent, and the league's model gateway expects one long-lived key in the `x-api-key` header.

The settings should name an environment variable, never the key's value. With `inference.provider` set to `gateway`, the `inference.credentials` block does this:

```yaml
inference:
  credentials:
    supplier: env
    env: { var: LLM_GATEWAY_KEY }
    send_as: { header: x-api-key }
```

`supplier: env` goes with the `env` line, which names the variable that holds the key, here `LLM_GATEWAY_KEY`. `send_as` names the header that carries the key. If `send_as` is left out, the server sends `Authorization: Bearer <key>`, which suits a gateway that reads bearer credentials but not this one. The variable itself still has to be passed to the server.